The manager of a community theatre has a design for a ticket-booking page and an idea of how it should work. He wants to bring that design into an app builder, describe changes in ordinary sentences, and watch the result take shape, and he dislikes juggling several separate tools to do it.

Vercel's v0 MCP server, listed in the Claude marketplace as "v0", is described as covering those steps together. v0 is Vercel's AI app builder, and the server is Vercel's official MCP server for it. According to the listing, users can import designs, start and manage chats, send prompts, and get live previews of generated apps, "all in one place."

For the theatre manager, the four activities match his plan: the design is imported, a chat holds the work, prompts carry his requests, and a live preview shows the generated app.